**Mid-conversation system messages late in an agentic session**

A mid-conversation system message is a `role: "system"` entry appended to `messages` in the Claude Messages API, available on supported models such as Claude Opus 5.6. It lets a long agentic session take on a new policy or persona after dozens of cached turns, for instance "from now on, write all SQL as parameterized queries," without reprocessing the history as a top-level `system` edit would. It also fits per-turn context that needs system-level weight but shifts too often for the cached prefix, such as a freshness note or a session deadline.